`slack` is the argument that identifies a channel on the `anthropic_beta_claude_tag_slack_channel` Terraform resource, and it takes Slack's own workspace and channel IDs. The workspace resource, `anthropic_beta_claude_tag_slack_workspace`, works differently: its `id` argument takes the Claude Tag ID, which starts with `slws_`. Both resources belong to the Anthropic Terraform provider and use the Claude Tag API, a beta for Claude Enterprise organizations only.